**Reproducing one federation setup in a second organization**

*We're standing up another Claude organization, and redoing the Workload Identity Federation config by hand sounds error-prone. Is any of it scriptable?*

Yes. Anthropic's Admin API creates and manages the three kinds of Workload Identity Federation (WIF) resource: service accounts, federation issuers and federation rules. Their endpoints sit under `/v1/organizations`, the same path prefix as the rest of the Admin API. That lets you describe the configuration as infrastructure as code, provision it from CI, and apply it again in another organization without repeating the steps in the Claude Console. One step stays manual in each organization: the federation rule that gives your automation the `org:admin` scope has to be created in the Console.